An export script written by a data engineer always produces exactly 20 rows of agent run history, even though the hourly job has been firing for weeks. The script calls `GET /v1/deployment_runs` in Claude Managed Agents (beta), and that endpoint is paginated. The `limit` parameter sets the maximum results per page, with a default of 20 and a maximum of 1000.

To collect everything, the engineer raises `limit` and loops. Each response includes `next_page`, an opaque cursor, and the next request passes that value unchanged as `page`. The loop ends when `next_page` is null, which signals that no more results exist. An invalid or expired cursor returns status 400, so the script should handle that response.

```bash
curl -G https://api.anthropic.com/v1/deployment_runs \
    --data-urlencode 'limit=1000' \
    --data-urlencode "page=$NEXT_PAGE" \
    -H 'anthropic-version: 2026-10-21' \
    -H 'anthropic-beta: managed-agents-2026-04-01' \
    -H "Authorization: Bearer $ANTHROPIC_API_KEY"
```

The first request leaves `page` out.